Would a 600k-word archive fit in 1M tokens? By the approximate ratios for Claude models, it depends on how the text is tokenized. At about 750k words per 1M tokens, the figure for older models, the count would come in under 1M. At roughly 555k words (or 2.5M Unicode characters) per 1M tokens, it would go over. The second ratio belongs to the current tokenizer, introduced with Claude Opus 4.7, and the first to models before it.